An unstyled interface, or CSS that never loads, calls for two checks when the web app uses Zoom's Video SDK UI Toolkit. One is whether the code imports the toolkit's stylesheet, `@zoom/videosdk-ui-toolkit/dist/videosdk-zoom-ui-toolkit.css`. The other matters where a bundler is involved (Vite or Next.js) and asks whether CSS handling has been enabled. Both checks come from "Common Issues", the UI Toolkit troubleshooting page in the partner-built Zoom plugin for Claude.